Describing all of an organization's infrastructure to Claude Code's auto mode classifier doesn't have to happen at once. The first additions on top of the default entries are the source control org and the key internal services. After those, list the trusted domains and cloud buckets. Everything else gets filled in when the classifier blocks an action. That sequence is the recommended order for building up `autoMode.environment`.